`compact_20260112`, the Claude API's native compaction edit (beta `compact-2026-01-12`), returns its summary of the earlier conversation as a typed `compaction` content block. The block slots natively into the conversation. The edit also handles tool-use pairing across the summary boundary, the point that divides the summarized turns from the turns that follow, so tool calls and their results stay correctly paired. A minimal hand-built compaction, such as the Claude Cookbook's sample published March 20, 2026, returns the summary as an ordinary user message labeled `[conversation summary]` instead.